Priya deploys Claude for Excel, PowerPoint, and Word through her company's LLM gateway. Her first manifest works, but the gateway token sits in it as plain text, and she wants it gone.

The Claude for M365 add-ins on third-party platforms have two preferred setups in which no credential appears in the manifest or in any URL.

The first is a bootstrap endpoint, a service she runs that returns configuration to the add-in. She sets `bootstrap_url` and `entra_sso=1` in the manifest, and the endpoint validates each user's Microsoft Entra token before returning `gateway_token`. The command `/claude-for-msft-365-install:bootstrap` builds one.

The second is Entra ID sign-in, where the add-in sends the user's own Entra access token to the gateway. It requires a gateway that validates Entra tokens, her own Entra app registration, and the manifest keys `gateway_auth_source=entra`, `entra_sso=1`, `graph_client_id`, and `entra_scope`.